**Tracing three requests from one support channel**

An elevator maintenance company's developer sees three outcomes when Claude runs `curl` in the support channel, and she wants one explanation for all of them.

Each request passed through Agent Proxy, Claude Tag's network layer, which applies the domain entries (allow or block rules for named hosts) of a Claude Tag Bundle.

1. A `GET` to `status.example.com` succeeded because an allow entry matched. A matching block entry would have refused it.
2. A call to a host that no entry or credential matches followed the network access setting of the channel's environment, the sandbox that Claude works in.
3. A `POST` to `status.example.com` was refused. When an entry names a host and allows only some methods (the default) or paths, Agent Proxy refuses unmatched requests to that host instead of deferring to the environment.

The Claude Tag API is in beta and limited to Claude Enterprise organizations.